September 1, 2026 was once the date on which one Claude model's price was due to rise to $3/$15 per million input/output tokens. That change will not take place. The model in question is Claude Sonnet 5, and its $2/$10 rate, described at launch as an introductory offer running through August 31, 2026, now stands as the standard price. One million input tokens plus one million output tokens on Claude Sonnet 5 cost $12 rather than the $18 that the scheduled increase would have produced.